Farmers paste a fresh soil report into an agronomy advisor on every turn, on top of a long cached crop manual. After a Claude refusal the app retries on another model with the discount token, and the developer is puzzled that the new report and the answer still cost full price.

Fallback credit (beta, Messages API, header `fallback-credit-2026-07-01`) has a narrow scope. It covers only the tokens that the refused request read from the prompt cache. Each model keeps a separate cache, so the retry has to write the conversation into the second model's cache, and the `fallback_credit_token` gets the previously read part billed at the read price.

In this app the manual qualifies, provided the first model read it from its cache. The newly pasted report was not a cache read, so it earns no credit. The refusal itself and the retry's other tokens are billed as usual.